An IT administrator at a game studio notices that some programmers sign in to Claude Code with personal claude.ai accounts on work machines. Reminder emails haven't changed the habit, and she wants logins to belong to the studio's organization.

The `forceLoginOrgUUID` setting does this. She sets it in Claude Code's managed settings to require claude.ai logins from specific organizations.

Programmers will see a side effect. With `forceLoginOrgUUID` set, first-launch setup shows the login prompt even after an earlier sign-in, and it appears whether or not the account belongs to one of the required organizations. Each programmer logs in with an account in a required organization. A contractor who has no such account has to ask the administrator to be added.